**A keyword filter in front of two hundred functions**

The internal help desk at a university has connected Claude to about two hundred functions, from resetting a library PIN to booking a lecture hall. An engineer wrote a keyword matcher that guesses which functions to send with each question, and it misses whenever a student phrases things oddly.

The Claude Platform feature to evaluate here is Tool Search. It is a tool in its own right with its own setup, so adopting it is a deliberate configuration step for the help desk, and Anthropic publishes guidance on when to use it.

Tool Search also interacts with the cache. A team that caches its requests should treat that interaction as part of the design. The engineer therefore has three things to work through: whether the help desk matches the guidance on when to use Tool Search, how to set it up, and how it affects caching.